**New to agents. What does the Python loop look like when Claude uses both tools and thinking?**

On the Claude API, you send a request, store the entire response, and stop unless Claude asked for a tool. If it did, you answer every `tool_use` block (a tool call) with a `tool_result` block, all in one user message, then repeat. Here `get_record` is a tool definition that takes an `id`, `RECORDS` is a dict of records, and `messages` already holds the user's question:

```python
client = anthropic.Anthropic()

while True:
    response = client.messages.create(
        model="claude-opus-5-6",
        max_tokens=16000,
        thinking={"type": "adaptive", "display": "summarized"},
        tools=[get_record],
        messages=messages,
    )
    messages.append({"role": "assistant", "content": response.content})
    if response.stop_reason != "tool_use":
        break
    results = [
        {
            "type": "tool_result",
            "tool_use_id": block.id,
            "content": RECORDS.get(str(block.input["id"]), "Not found"),
        }
        for block in response.content
        if block.type == "tool_use"
    ]
    messages.append({"role": "user", "content": results})
```

Appending `response.content` whole is what returns the thinking blocks unchanged.